**A leftover variable in the shell**

A terminal used earlier for cURL requests or for API-key work can carry a credential that takes precedence over federation. If SDK or CLI code for Linked billing, the Claude API beta that bills customers' organizations, runs in that terminal, the leftover value wins over the federation settings of the operator service account, the identity that the back end sends requests as. The two variables with this priority are `ANTHROPIC_AUTH_TOKEN` and `ANTHROPIC_API_KEY`. Unset both for SDK and CLI runs, and confine `ANTHROPIC_AUTH_TOKEN` to the environment that runs cURL.